**Why does my agent's memory store hold three versions of the same preference?**

*After a couple of months, one entry says tabs, another says spaces, and a third repeats the first. Is my agent writing memories wrong?*

Not necessarily. In Claude Managed Agents, an agent writes to its memory store while it works, and each write is local and incremental. Across many sessions, duplicates, contradictions and stale entries pile up in the store as a result. Dreams exist for this problem. A dream lets Claude review past sessions and curate the agent's memory, cleaning up what those scattered writes left behind. The feature is in research preview on the Claude API, so you have to request access before using it.